# Worked example: a missing clock-out in payroll-prep

The timesheet intake reference for payroll-prep, a skill in Anthropic's Small Business plugin, ends with an example built around a sample company, Okonkwo Mechanical. It covers the week ending 3/15 for a crew of five.

**What came in.** Gusto, one of the payroll sources that the skill can pull from, was not connected. Ray uploaded a shared sheet with in and out times, and breaks had not been deducted. It was confirmed that breaks are 30 minutes, unpaid, taken daily and not punched.

**Roster check.** The list of workers matched the last period except for one new apprentice, Dee, who started during the week.

**Normalizing.** The skill tells Claude to put hours into a table in which each person gets one row for each day:

```
person | date | in | out | break_min | regular | ot | pto | holiday | job
```

Marcus's row for 3/12 had a 6:40 AM value for `in` and nothing for `out`. The rule for such a row is that its hours are recorded as unknown. Claude is not to estimate them.

**What was reported.** The intake report read:

> 5 people, 214 hours readable, 1 shift with no clock-out (Marcus, Thursday), 1 new hire to confirm hours for (Dee, started 3/12).

Four items make up that report. It gives the headcount and the total of hours that could be read. It lists the shift with no clock-out, by person and day. It also names the mid-period new hire whose hours need confirming, along with the start date.